Every quarter, Wen, a junior associate, prints the earnings call transcript, highlights management's comments and compares them with her team's forecast line by line. It takes her most of an evening.

This comparison is a job for Claude Cowork. Wen attaches the folder that holds the financial model, and Claude reads the model from it. Claude pulls the earnings release and call transcript through the S&P Global connector, which she must enable, and checks the model against both.

Two kinds of findings come back. One is where her forecast was off, for example a reported gross margin of 45.7% against the 42.4% her model implied. The other is which assumptions the transcript doesn't support, such as an FY28 margin figure when management gave no FY28 guidance on the call. Wen decides what to change, and the edits happen afterwards in Claude for Excel.